**When adding or removing an MCP tool costs a cache miss in Claude Code**

Disabling a server in `/mcp`, removing a tool through a deny rule, connecting a new server, or gaining tools from a dynamic tool update can each invalidate Claude Code's prompt cache. Such changes add or delete definitions at the front of the request, so the cached prefix stops matching. This applies when MCP tools load upfront instead of being deferred, which is the case when tool search is off or unavailable. Models before Opus 4.5, Sonnet 4.5 and Haiku 4.5 on Google Cloud's Agent Platform are one example.